Get Compliance Settings, the Claude API endpoint that returns an organization's Compliance Settings, can be called with curl against `api.anthropic.com`. The request sends the `anthropic-version` header and passes the key from `$ANTHROPIC_API_KEY` as a bearer token in the `Authorization` header. The response's `state` shows whether the Compliance API is enabled.

```bash
curl https://api.anthropic.com/v1/organizations/compliance_settings \
    -H 'anthropic-version: 2026-10-21' \
    -H "Authorization: Bearer $ANTHROPIC_API_KEY"
```